`/regulatory-legal:customize` is a skill in the regulatory-legal plugin, which is part of Anthropic's claude-for-legal repository on GitHub. It provides guided customization of a user's regulatory practice profile, the saved configuration that the plugin's first-run cold-start interview builds. With it, a user can change a single item, for example a watched regulator, a materiality threshold or a feed source. The user does not repeat the whole cold-start interview and does not edit YAML by hand.